**Worked example: a Claude Tag request for a meeting summary**

A team lead wants Claude Tag (`@Claude` in a workspace channel) to prepare material for a planning meeting. She posts this in the channel where the feedback lives:

```
@Claude Summarize the onboarding feedback from last month so we can
choose what to fix first at Thursday's planning meeting. I want one
page, grouped by theme, posted in this thread. Use this channel and
the attached survey export. The summary pinned here shows the format
I like. Link the source for each theme, and separate what you verified
from what you inferred. The readers are engineers, so keep it plain and
skip the polish. Bring any ranking decision back to me, and post a
message at the bigger decision points.
```

The first two sentences give the goal, its purpose, the shape of a good result and its destination. She lists no procedure, since the intent is enough for Claude to handle unstated details sensibly.

Next come the inputs. Claude can read the channel, search the workspace, and use that channel's connections or attached files, so she names the ones to use and says where an example of a good result sits.

The request for links and for a verified-versus-inferred split gives her a way to check the work. A rubric describing a good result would serve the same purpose.

Audience, polish and the reserved ranking decision are priorities, and they steer Claude's judgment if a choice comes up that she did not expect.

Her last clause deals with notifications. On a longer task Claude keeps a progress checklist in one message and edits it in place, and those edits notify nobody. Asking for a message at the bigger decision points gets one posted in the thread.